**What skills would I come away with after Claude Academy's AI Fluency for Scientists course?**

AI Fluency for Scientists (beta), which Claude Academy offers for working life scientists, names three things you will be able to do by the end. First, you can get help analyzing sensitive data without sharing the data. Second, you can ask for answers you are able to check, with the code, assumptions and sources shown. Third, you can hand off a whole workflow and test whether you can trust the result. The course is a structured program on approaching your work in an AI-fluent way, and most of its lessons are hands-on exercises in Claude.